**How to connect Box to the law-student plugin and read the result**

The law-student plugin in Anthropic's claude-for-legal repository can save outlines, flashcard decks and notes to document storage: Google Drive, SharePoint, Box or Dropbox. It reaches these services through MCP connectors, integrations whose tools Claude can call. The plugin's cold-start-interview skill uses Box as its example of how to connect one.

1. **Decide whether you want a connector.** None is required, because every feature works with local file access alone. Where a connector is missing, a feature falls back to a manual alternative instead of failing silently. Without Box, you paste documents in yourself, and with it, document pulls become automatic.
2. **Add Box in Claude Cowork.** Go to Settings → Connectors → Add → Box, then sign in.
3. **Or add Box in Claude Code.** Put the Box MCP in your config, or add it through `/mcp`.
4. **Let the interview test it.** When you run `/law-student:cold-start-interview`, the skill directs Claude to probe each connector where it can by calling a simple MCP tool, such as a list or a search. An entry in `.mcp.json` only makes a connector *available*. It counts as *connected* when it actually responds, and the skill warns that confusing the two "destroys trust."
5. **Read the mark.** A ✓ means connected and tested, and Claude may give it only after a successful response. A ⚪ means configured but not verified, which happens when Claude has no way to probe the connector, so you should open your MCP settings to confirm. A ✗ means not found, and the report names the manual fallback and explains how to connect.